The portfolio analytics block in the `/pre-meeting` template of Anthropic's Claude for Financial Advisors plugin has three lines, and each is omitted independently when its read is unavailable. Volatility and risk drivers are stated as within or outside the reference, the comparison point named in the Data Note. Stress test impact is listed worst first and presented as hypothetical shocks on current holdings, not a forecast. Allocation versus the closest model gives the platform's nearest match, which is not a judgment that the household's split is right.